An opener for a rep's meeting can come from three kinds of news about the account: recent company funding, a product milestone, or strong community advocacy. If one of them applies, it is to be flagged at the top of the weekly brief along with the other priorities for the week. Claude receives this instruction from the briefing guide of weekly-prep-brief, a skill in the Common Room plugin found in Anthropic's knowledge-work-plugins repository.